**Getting a natural-language answer after a tool runs**

"So 15910385 divided by 193053 equals 82.41459599177428." That sentence, alone in one text block, was Claude's second response in the Claude Cookbook recipe "Using a calculator tool with Claude", published April 3, 2024 with `claude-opus-4-1` as its configured model. To get it, the Python code resent the conversation with the calculator's output attached:

```python
messages=[
    {"role": "user", "content": user_message},
    {"role": "assistant", "content": message.content},
    {"role": "user", "content": [
        {"type": "tool_result", "tool_use_id": tool_use.id, "content": tool_result}
    ]},
]
```

The piece carrying the output is the `tool_result` block, tied to Claude's earlier `tool_use` request by the matching `tool_use_id`.